As the middle option among Claude's three build paths, the Claude Agent SDK supplies two things, the agent loop and tool execution, and leaves the operation of the process to the developer. It suits someone who does not want to write those two pieces but still wants to be the one running the process. On one side of it is the Messages API, where the developer writes the loop. On the other side is Claude Managed Agents, where Anthropic also hosts the runtime.